The header allowlist in the Claude Tag gateway sample contains three request headers: `Accept`, `Accept-Language` and `Content-Type`. Only these are forwarded to downstream services. The `Authorization` header is replaced with the downstream credential, so the Claude Tag token is never passed on. Caller-supplied trust context, such as `X-Forwarded-For`, `X-Real-IP` and `Forwarded`, is dropped too. If it were forwarded, it would arrive on the gateway's credentialed connection and let an authorized agent spoof its network identity to those services.